An option label in AskUserQuestion, the tool through which Claude Code slash commands ask the user questions, is the short name shown for one choice, such as "OAuth 2.0" or "JWT". The plugin-dev plugin's command-development skill recommends, in its interactive-commands reference, that each label run 1-5 words, be specific and descriptive, and avoid jargon that comes without context.